**Q: Since the brief is written for my company, I expect competitive-brief plays up rivals' flaws so we look good. Right?**

That is the opposite of what it instructs. For the Strengths and Weaknesses part of a brief, the competitive-brief skill in Anthropic's product-management plugin tells Claude: "Be honest and evidence-based — do not dismiss competitors or inflate their weaknesses." Each competitor gets both sides. Under strengths, Claude is to cover where the competitor genuinely excels and what its customers praise. Under weaknesses, Claude is to cover where it falls short and what its customers complain about. Customer praise and complaints are thus named explicitly as content on each side of the assessment.